**Q: reg-gap-analysis vs policy-monitor in Claude for Legal: what's the difference?**

Both belong to the privacy-legal plugin in Anthropic's Claude for Legal repository, and they compare different things.

`/privacy-legal:reg-gap-analysis` starts from a regulation. It diffs that regulation, meaning it compares it for differences, against current policy and practice.

`/privacy-legal:policy-monitor` is concerned with the privacy policy itself, and its job is to keep that policy current with practice.

So the first checks policy and practice against a regulation, while the second keeps the written policy in line with what is done in practice. Each is invoked as a slash command, and each produces a draft for attorney review rather than legal advice.